**How do I make the README advice in `claude plugin validate` go away? I pasted the line it gave me and it's still nagging.**

The `Advice` block (Claude Code v2.1.295 or later) appears when a plugin's README has no line that installs the plugin from a marketplace. Normally you clear it by pasting the suggested line into the README that the block names, then running `claude plugin validate` again in your shell.

Check whether your line holds the placeholder `<owner>/<repo>`. Pasting that unchanged doesn't clear the advice, because the line needs your marketplace's real source, as in:

```text
/plugin install deploy-helper --marketplace acme/tools
```